# Worked example: a reusable Skills helper that reports token usage

An analyst plans to send many prompts to Claude's document skills and wants one Python function that makes the call and shows the tokens it consumed. The pattern comes from the Claude Cookbook notebook "Claude Skills for financial applications" (October 15, 2025) and uses the Anthropic Python SDK.

The client is built first. `load_dotenv` reads the `.env` file, `os.getenv` fetches `ANTHROPIC_API_KEY`, and a missing key raises a `ValueError`.

```python
import os
from pathlib import Path
from anthropic import Anthropic
from dotenv import load_dotenv

load_dotenv(Path.cwd().parent / ".env")
API_KEY = os.getenv("ANTHROPIC_API_KEY")
if not API_KEY:
    raise ValueError("ANTHROPIC_API_KEY not found. Please configure your .env file.")
client = Anthropic(api_key=API_KEY)
MODEL = "claude-sonnet-5-5"
```

Only the prompt and the list of skills vary between calls, so the function fixes everything else.

```python
def run_skills(client, prompt, skills):
    response = client.beta.messages.create(
        model=MODEL,
        max_tokens=4096,
        container={"skills": skills},
        tools=[{"type": "code_execution_20250825", "name": "code_execution"}],
        messages=[{"role": "user", "content": prompt}],
        betas=[
            "code-execution-2025-08-25",
            "files-api-2025-04-14",
            "skills-2025-10-02",
        ],
    )
    print(f"{response.usage.input_tokens} in, {response.usage.output_tokens} out")
    return response

run_skills(
    client,
    "Create a Profit & Loss summary workbook.",
    [{"type": "anthropic", "skill_id": "xlsx", "version": "latest"}],
)
```

The fixed values are the notebook's own. Its model is `claude-sonnet-5-5`, and its `max_tokens` setting is 4096. The call goes through the beta method, whose `betas` argument names three beta features: `code-execution-2025-08-25`, `files-api-2025-04-14` and `skills-2025-10-02`. After the response arrives, `response.usage.input_tokens` gives the input token count and `response.usage.output_tokens` gives the output token count, which the function prints on one line.